**Q: I assumed I could look up a Managed Agents memory store by putting its name in the URL. Is that how the retrieve call works?**

No, the path takes the store's ID. The Claude API's beta Retrieve a Memory Store endpoint, `GET /v1/memory_stores/{memory_store_id}`, has exactly one path parameter: `memory_store_id`. It is a string, and it holds the ID of the memory store that you want back. These IDs have the form `memstore_...`, so a value beginning with `memstore_` is what belongs in the URL.

A memory store, the workspace-scoped container for agent memories in Claude Managed Agents, does have a `name`, and that field appears in the example response. The identifier that the path asks for, though, is the `memstore_...` ID.